**Q: What hour categories does Claude add up when it preps payroll with Anthropic's small-business plugin?**

Six of them. The payroll-prep skill in Anthropic's small-business plugin (GitHub repository anthropics/knowledge-work-plugins) has a step for totaling hours, and in it Claude is told to compute regular time, overtime, double time, PTO (paid time off), holiday time and unpaid time. Those figures are built at three levels in order: first for each person, then for each crew, and finally for the payroll run as a whole. An owner can therefore see one worker's overtime, that worker's crew total and the company-wide number from the same calculation.